**Q: I heard there's a Claude plugin for building on Zoom. Does it have anything that explains the basics of how the Zoom REST API is laid out?**

Yes. The Zoom Plugin is a partner-built Claude plugin in Anthropic's `knowledge-work-plugins` GitHub repository, made for planning, building and debugging Zoom integrations. Its `rest-api` skill includes a reference titled API Architecture, found at `partner-built/zoom-plugin/skills/rest-api/concepts/api-architecture.md`. That document describes core design patterns for the Zoom REST API and covers five topics: base URLs, regional routing, identifiers, time formats and request conventions. Under identifiers, for example, it explains the `me` keyword in API paths and the difference between a Meeting ID and a meeting UUID.